A language tutoring app keeps long practice sessions short by replacing the oldest exchanges with a paragraph that its own code writes. It keeps the last few turns untouched, thinking blocks included. After the first trim, requests to Claude Haiku 5.5 can start failing with a 400 error, even though nobody edited the recent turns.

Preserved thinking in the Claude API explains the symptom. On models with that feature, a prefix check fails when the system prompt, tools, or earlier messages before a thinking block have changed. A kept turn's thinking originally followed messages that the app has now summarized or cut. Those messages are gone, so the thinking fails the check, however faithfully the turn itself was copied.

The developer has two remedies after such a trim: strip the thinking from the kept turns, or send `"drop_block"`.